On the train home, Hannah, a dental hygienist, tries to link her Function account to Claude using the Claude Mobile app and cannot get it done. Nothing is wrong with her account. The initial setup of the Function Health connector, which brings a member's Function lab results into Claude, cannot be completed from the Claude Mobile app.

She has to use Claude.ai or the Claude Desktop App instead. The steps for an individual Claude user are:

1. Open Settings > Connectors.
2. Find "Function Health".
3. Click "Connect".
4. Follow the instructions to log in with Function credentials.

Hannah is on Claude Pro in the United States, and the connector is available there to Pro, Max, and Ultra users. That evening she opens the Claude Desktop App on her laptop and works through the four steps.